**What Legacy does in Slack channels**

Legacy is the name for the earlier Claude in Slack, the retired version of the `@Claude` app that Claude Tag replaces. A Slack workspace or channel that is still on Legacy no longer gets answers in channels. In a workspace paired with a Claude organization, a mention of `@Claude` in such a channel receives a notice or no reply. Workspaces that no organization has paired behave differently: people who mention or message `@Claude` there get a reply that the workspace isn't set up for Claude Tag.